A session object's `usage` field in Claude Managed Agents (beta) is a cumulative account of what the session consumed. It covers four things: token counts, server tool use, active time, and the tracked list cost. The C# and Go SDKs capitalize the name as `Usage`. For the latest totals, fetch the session once it has gone idle.